A chip-design assistant launches lengthy circuit simulations as async tools, answering each tool call with `status: "running"` until the output arrives. The developer budgets tokens on the assumption that finished simulations will be pruned like any other old output, and the numbers come out wrong.

Tool result clearing (`clear_tool_uses_20250919`), a context editing strategy in beta on the Claude API under the header `context-management-2025-06-27`, makes an exception for these calls:

- It never clears a call that was answered with `status: "running"`.
- It never clears any of that call's results, even after the call has ended.
- It does not count the call for `keep`, or for a `trigger` expressed in `tool_uses`.
- The call's tokens stay in the prompt.

The developer should budget for simulation calls and their output remaining in context, and set `keep` and any `tool_uses` trigger with only the other tool calls in mind.